**Briefing: Where root-cause-capa Fits in Claude for Manufacturing**

**Subject.** `root-cause-capa` is one of the skills in the Claude for Manufacturing plugin, published in the `anthropics/claude-plugins-official` repository as a reference implementation that is not actively maintained or monitored. The skill proposes ranked candidate causes for a nonconformance and drafts the 8D, an eight-discipline corrective action report.

**Position.** The plugin arranges skills in chains, and this skill is step 2 in two of them. In Chain 2, inspection to CAPA (corrective and preventive action), it picks up from `ncr-writeup`, and the chain closes on the 8D together with its redacted customer pack. In Chain 5, supplier escape to alternate source, its role is to emit the supplier-caused flag, which triggers `supplier-quote-request`.

**Metrics.** Two are named for the skill: CAPA closure time and first-pass yield.

**Reference material.** Four files in the skill's `reference/` folder are tied to particular steps of an investigation.

- `reference/time-alignment.md` is loaded at Step 1 in every run. The skill identifies Step 1 as its highest-risk step.
- `reference/pattern-checks.md` is loaded at Step 2 and describes the four computed checks and how to report them.
- `reference/8d-and-candidates.md` serves Steps 3 to 5, covering causal chains, ranking and the eight disciplines.
- `reference/redaction.md` is loaded at Step 7 and covers what comes out of the customer pack, what must stay, and the redaction diff.

The Step 7 file bears directly on the end of Chain 2, because nothing customer-facing leaves without review of the redaction diff. The pack is drafted and handed to a person, and the skill never sends it.